**Where does the Claude Code self-hosted orchestrator expose Prometheus metrics? Is there a separate port?**

It uses the same port as its health check. The orchestrator is the optional autoscaling process that starts runners as sessions queue in a Claude Code self-hosted environment (public beta on Team and Enterprise plans), and it answers `GET /metrics` alongside `/healthz`. The runner, which executes the cloud sessions on your hosts, works the same way: both serve `/metrics` on their `--health-port`, which defaults to 8080.

Orchestrator series start with `claude_code_self_hosted_orchestrator_`. One of them always has the value `1` and carries identifying labels:

```
claude_code_self_hosted_orchestrator_info{version,pool_id,orchestrator_uuid,hostname}
```

The `pool_id` label is the environment ID, in the form `ccpool_...`, because metric series still say `pool` for an environment.